**Q: Zsh, Claude Code, corporate LLM gateway. Is there a curl command to test it?**

Export `ANTHROPIC_BASE_URL` and `ANTHROPIC_AUTH_TOKEN` in your shell, then run this in Bash or Zsh:

```bash
curl -sS -w '\n%{http_code}\n' -X POST "$ANTHROPIC_BASE_URL/v1/messages" \
  -H "Authorization: Bearer $ANTHROPIC_AUTH_TOKEN" \
  -H "anthropic-version: 2023-06-01" \
  -H "content-type: application/json" \
  -d '{"model": "claude-sonnet-4-6", "max_tokens": 1, "messages": [{"role": "user", "content": "."}]}'
```

It asks `claude-sonnet-4-6` for a single token directly through the gateway, with Claude Code closed. Some gateways expect keys in the `x-api-key` header. For those, export `ANTHROPIC_API_KEY` and replace the `Authorization` header with `x-api-key: $ANTHROPIC_API_KEY`. The exports are required even when a Claude Code settings file holds the same values.